**GitHub repo IDs in a federation rule: numbers or strings, and where do I find them?**

*Filling in `repository_id` and `repository_owner_id` for a Claude Admin API workload identity federation rule in Python. They look numeric, so I was going to pass ints.*

Pass strings. Every claim value inside a federation rule's `match` is a string, so both IDs need quotes even though they look like numbers. This GitHub CLI command prints the repository ID followed by the owner ID:

```bash
gh api repos/OWNER/REPO --jq '.id, .owner.id'
```

Put the two results between the quotes in the `match` argument of `client.beta.organization.federation.rules.create`:

```python
match={"audience": "https://api.anthropic.com",
       "claims": {"repository_id": "<repo-id>", "repository_owner_id": "<owner-id>",
                  "ref": "refs/heads/main", "event_name": "push"}}
```